Interviewers are reminded of what role is being filled, why it is being filled, and which stage of the process their guide applies to (phone screen, full loop and so on) in one paragraph at the top of the guide. Anthropic's small-business plugin, through the interview guide reference of its job-post-builder skill, calls that paragraph the Role Summary and places it first among the guide's five parts.